**Calling Stream Session Thread Events with curl**

Stream Session Thread Events, a beta Managed Agents endpoint, streams one thread's events from the Claude API at `api.anthropic.com`. The curl request puts the session ID and thread ID in the path, sets the version and beta headers, and passes the API key as a bearer token in the `Authorization` header:

```bash
curl https://api.anthropic.com/v1/sessions/$SESSION_ID/threads/$THREAD_ID/stream \
    -H 'anthropic-version: 2026-10-21' \
    -H 'anthropic-beta: managed-agents-2026-04-01' \
    -H "Authorization: Bearer $ANTHROPIC_API_KEY"
```